Noor reviews spending for an analytics team whose Claude Code clients reach an LLM gateway with `CLAUDE_CODE_USE_VERTEX=1` and `ANTHROPIC_VERTEX_BASE_URL`. She expected small chores, like naming a session, to run on a Haiku model, but the logs show Sonnet for some developers and their main model for others.

Claude Code calls these chores background tasks, and session titles are one example. When it connects to a gateway in the Amazon Bedrock format or the format of Google Cloud's Agent Platform, it runs them on the default Sonnet model, or on the main model once one is selected.

That default applies only when `ANTHROPIC_DEFAULT_HAIKU_MODEL` doesn't pin a model. If Noor wants background tasks on a particular model, developers set that variable to it, and Claude Code uses the pinned model instead.